A Claude Tag Bundle, which holds Plugins, has a string identifier beginning with `capp_`. When someone asks the Claude API for a Bundle's Plugins, that string tells the API which Bundle is meant, and it is written directly into the URL, as in this request:

```
GET /v1/organizations/claude_tag/bundles/capp_011CZkZjLP1cWxj5EtMmdgbq/plugins
```

The slot it fills is the path parameter `bundle_id`, the single path parameter that the beta Get Bundle Plugins endpoint takes.